A bring-your-own Entra app lets the Claude Office add-in receive almost any config key as a directory extension, meaning a per-user value registered on the customer's app and passed in the ID token. Six keys are excluded: `entra_sso`, `graph_client_id`, `graph_cloud`, `entra_scope`, `gateway_auth_source` and `allow_1p`, which the add-in reads from the manifest only. The 256-character limit on values still applies, so anything longer, such as most `access_policies` arrays, belongs in the manifest or in a bootstrap response.